Port IO, a Claude marketplace plugin that connects Claude to Port's context lake and software catalog, does more than look things up. Its listing states that users can "Execute governed self-service actions and workflows with built-in guardrails." The description of those actions and workflows as governed, and of the guardrails as built in, is the listing's own claim.